**`distinct_dropped_blocks`: is that the number of failed requests?**

No. It is the number of turns of reasoning that the conversation lost. `drop_block_probe.py` replays captured Claude API requests against the preserved-thinking check, which invalidates `thinking` blocks after an edit to earlier history on models such as Claude Fable 5.1 and Claude Haiku 5.5. Its per-conversation summary gives three things: `first_break_turn`, the turn where the conversation first broke; `distinct_dropped_blocks`; and the patterns seen. A block that fails on many later requests counts once, because the probe identifies it by the block itself. To run the `drop_block` replay (billed) and save the results:

```text
python3 shared/preserved-thinking-migration/drop_block_probe.py captures/ --yes --json probe.json
```